Hosts cap the size of tool results, which matters for an MCP app whose tool output feeds an in-chat widget. Two techniques are paired with those caps in Anthropic's `mcp-server-dev` plugin: prune first and then truncate, and load heavy assets via `callServerTool`. The caps and both techniques are the subject of `references/payload-budgeting.md` in the `build-mcp-app` skill.